Ravi, a backend engineer at a grocery delivery company, wrapped each internal endpoint as a function the model can call and hands back the raw response unchanged. One of those functions bills the customer's card. He wants to know how a reference design would treat this.

The `/review-commerce-agent` command in the commerce-builder Claude Code plugin lists this finding as "Thin tools; results passed through". The `anthropics/commerce-agents` reference replaces it with one method per system and typed results, and nothing charges. Ravi's billing function and his raw responses both depart from that pattern.

The pattern is implemented in the role's `backend.py` and `tools/registry.py`, where the role is shopping or merchant, and the commerce-architecture skill covers it. If Ravi picks rows to convert, his existing service calls first become a `StorefrontBackend` or `MerchantBackend` subclass, which lets the rows land one at a time.